**Channels where the Claude Tag `thread` mode is never available**

The `thread` reply mode, `{"type": "thread"}`, has Claude Tag start a session in a thread under new top-level Slack messages from workspace members. In the Claude Tag API (beta, Claude Enterprise organizations only), three kinds of channel never offer it:

* A channel in which Claude hasn't been used, even one that the same request sets up
* A code channel, meaning a channel started from another, parent channel
* A channel shared with another organization or across workspaces